"Switch to a different Identity Provider (IdP)" is the Claude Help Center article about moving a team from one identity provider to another. IdP is the abbreviation for Identity Provider. The article is one of five listed directly in the "Identity management (SSO, JIT, SCIM)" collection, which covers single sign-on (SSO), provisioning, and directory sync for a team.